**Q: We deploy Claude Code's sandbox config through managed settings, so I figured developers can't alter any of it. Correct?**

Only partly. For two keys, `sandbox.enabled` and `sandbox.failIfUnavailable`, the managed value applies whenever managed settings set them. Array keys behave differently: Claude Code merges them across all the settings scopes a session loads, which means a developer can append entries to a list from their own settings files.

To restrict that, use the managed-only locks, which limit the sandbox settings developers can change. A managed file that fixes both Boolean keys looks like this:

```json
{
  "sandbox": {
    "enabled": true,
    "failIfUnavailable": true
  }
}
```

That file turns on Bash sandboxing and generally makes Claude Code exit at startup if the sandbox fails its platform and dependency check.